Creating an SMS consent policy in the Zoom Number Management API means sending POST to `/number_management/sms_consent`, the operation `CreateSMSConsent`. That path also serves listing with GET (`ListSMSConsents`) and deletion with DELETE (`DeleteSMSConsents`). Changing one policy requires its ID and the operation `UpdateSMSConsent`:

```
PATCH /number_management/sms_consent/{consentId}
```

A GET there, `GetSMSConsent`, retrieves the policy. The Zoom plugin's reference lists all five under the SMS Consent tag.